A developer building a telehealth desktop client on Windows draws meeting video in her own window, and now she needs a place to display a doctor's screen when the doctor presents a chart. The Custom UI example for the Zoom Meeting SDK on Windows, part of the partner-built Zoom plugin in the anthropics/knowledge-work-plugins repository, uses an `ICustomizedShareRender` for this. The Custom UI manager, `pCustomUIMgr`, creates it inside the app's Win32 window, `hMyWindow`, using that window's client rectangle. The render then receives an event listener through `SetEvent` and stays hidden until someone shares.

```cpp
ICustomizedShareRender* pShareRender = nullptr;
RECT rc;
::GetClientRect(hMyWindow, &rc);
pCustomUIMgr->CreateShareRender(&pShareRender, hMyWindow, rc);
pShareRender->SetEvent(&myShareEventListener);
pShareRender->Hide();
```

The call to `Hide()` comes last, so the share render exists ahead of time but displays nothing yet.